Text that Claude authored can turn into an accepted URL source on Claude Managed Agents (beta) by passing through a custom tool that repeats what it receives. For direct calls, the result counts unless marked `is_error: true`, and that satisfies the multiagent rule that a URL from another agent must have reached it through an accepted source. When scripts make the calls, as in sessions with async tools, Claude must first read that the script finished, then write out the entire URL in a message or later script; error-marked results still don't count. The check involved belongs to `web_fetch`.